**`/resume` search in Claude Code 2.1.359**

`/resume` includes a search for finding an earlier Claude Code conversation. Version 2.1.359, released January 5, 2027, improved that search so that it matches the words of a conversation's title in any order. A conversation titled "fix login bug", for example, can be found by typing "bug login fix".